Locating a table, a column, a file, a glossary term or a policy somewhere in an enterprise catalog is the search task handled by one plugin in the Claude marketplace. Those five item types are what its listing says it can find, with the search reaching across the enterprise catalog. The plugin is named Informatica, and it works with Informatica Intelligent Data Management Cloud.